Claude Code plugins, Anthropic's packages of slash commands, subagents, MCP (Model Context Protocol) servers, and hooks, are designed to toggle on and off as needed. Anthropic's guidance from October 9, 2025 is to enable a plugin when its specific capabilities are needed and disable it when they are not. The stated purpose of disabling is to reduce system prompt context and complexity.